**From a type error to a pushed branch**

Say `src/utils.ts` has a type error and you want the correction on its own branch. You tell the agent in ordinary words: "Fix the type error in src/utils.ts, commit it to a new branch, and push it." That text reaches the Claude Managed Agents (beta) session as a `user.message` event. Branch creation, commits and pushes for pull request work are available to the agent with the GitHub MCP server.